**I updated Xcode yesterday and now some of Claude's tools in the Claude Science app on my Mac won't start. The error says something about an Xcode license, which is odd since I'm not even using Xcode for this. What's the link?**

The link is Python. macOS won't run the Python that comes with Apple's developer tools until the Xcode license is accepted, and this error usually appears right after an Xcode update. In the Claude Science desktop app (now closed, with Claude Science moved into Claude), that blocks some of Claude's tools from starting.

You can fix it either way: open Xcode and agree to the license with an administrator account, or run this in Terminal:

```bash
sudo xcodebuild -license accept
```

Then ask Claude to try again.